Before the spring appeal, Owen, who handles fundraising for an animal shelter, wants to know which of last year's emails drew a response. He also wants the new appeal to end up in the shelter's email account, not in a document he must copy from.

The ActiveCampaign connector for Claude is described as covering both halves. Its listing in the Claude marketplace says: "Review past campaigns and customer activity to plan your next move, then build and revise the work directly in your account." The order matters for Owen. He first looks back at earlier campaigns and at what supporters did, uses that to decide on the appeal, and then builds it and makes revisions in the shelter's own ActiveCampaign account. This is the listing's account of how the connector is meant to be used.